**Worked example: one deployment budget across a month of Fridays (Python)**

A Claude Managed Agents scheduled deployment (beta; the SDK sets `managed-agents-2026-04-01` automatically) writes release notes every Friday evening with a $5 cap per session:

```python
deployment = client.beta.deployments.create(
    name="Friday release notes",
    agent=agent.id,
    environment_id=environment.id,
    async_tools={"type": "enabled"},
    initial_events=[
        {"type": "user.message",
         "content": [{"type": "text", "text": "Post this week's release notes."}]},
    ],
    schedule={"type": "cron", "expression": "0 20 * * 5",
              "timezone": "America/Los_Angeles"},
    budget={"type": "limit",
            "max_list_cost": {"amount": "500", "currency": "USD"}},
)
```

The POSIX cron fields run minute, hour, day-of-month, month, day-of-week, and the timezone is an IANA name. The `amount` is a string of cents, and `USD` is the only currency.

- **Week 1.** The $5 cap is copied onto the fired session, which acts like any budgeted session from then on.
- **Week 2.** While that week's session is running, the team updates the deployment to `"1000"`. The running session stays at $5, because only its own session update can change its cap.
- **Week 3.** The newly fired session receives $10. Afterward, an update with `budget: null` clears the deployment's budget.
- **Week 4.** Another update adds a budget back before firing time. Deployments permit this, and their budget update rules differ from a session's.

To match weeks with sessions, list the runs:

```python
for run in client.beta.deployment_runs.list(deployment_id=deployment.id):
    print(run.created_at, run.session_id or run.error.type)
```

Successful triggers print a session ID, and failed ones print the error type.